Shell commands in a Linux Code session can end up running unsandboxed, the same way they run on Windows, if the operating-system-level sandbox fails to start or a required package is missing. For Claude Desktop on Claude for Government, keeping the sandbox working on Linux means each workstation must have both prerequisite packages installed: `bubblewrap` and `socat`.